**`principal.issuer` and three other issuer URL matches**

`principal.issuer`, in callback requests for short-lived tokens, is one of four places where your services may match an issuer's URL in self-hosted Claude Managed Agents. The others are:

* Rules and grants in your own authorization service
* Rules on the `actor_iss` claim of agent tokens
* Rules on headers filled with `from: creator_issuer`

Add the HTTPS URL to each such rule before you switch the issuer to HTTPS. A deny rule that you overlook silently stops applying.